"Institutional-quality analysis, not institutional-looking templates" is the aim set for Claude when it builds a peer comparison spreadsheet. Clear structure, statistical rigor and transparent formulas stay constant, while the execution changes with the context. If a user supplies an example or states a preference, that always overrides the defaults. Both rules come from comps-analysis, the comparable company analysis skill that Anthropic publishes in anthropics/financial-services.